**Should my Inference hooks label rule deny `unreadable` files, or let them through? I keep going back and forth.**

Either choice costs something. In Claude Enterprise Inference hooks file checks (beta), `sensitivity_labels.type` is `unreadable` when a file is able to hold a Microsoft Purview label but Anthropic failed to read one.

Denying it catches several groups of files: old Office files that have no label, encrypted newer Office files and PDF files needing a password or key when they have no readable label, and files that are `unreadable` for any other reason, such as damage.

Allowing it opens a way around your rule, because a person can trigger this answer, for instance by encrypting the file. The decision is your policy, but your AI security server's rule must state one for `unreadable`.